**Submitting a connector that shows interactive UI**

Some internet-hosted MCP servers present interactive UI as well as providing tools and data to Claude. An author who wants such a server in Claude's Connectors Directory uses the developer portal and submits it as a remote server. The author must also prepare screenshots, which fill the carousel on the directory listing. A remote server with this kind of interactive interface is called an MCP App.